An operations engineer at a travel-itinerary startup keeps a shared spreadsheet to track what happens across the company's Claude Platform on AWS organization. She would prefer a dashboard that pulls from a real log.

The Compliance API's Activity Feed fits. It is the audit log for the whole organization, and access transparency events are among its contents. One IAM action authorizes reading it:

| Action | Route |
| --- | --- |
| `ListComplianceActivities` | `GET /v1/compliance/activities` |

The dashboard's role needs `aws-external-anthropic:ListComplianceActivities` with `Resource: "*"`, since the action is account-scoped. Permission alone is not enough: until the Compliance API has been set up for the organization, the route answers with an error. If the first request fails under a correct policy, she should confirm that this setup is done.